Just before publishing a company-wide Claude add-on called `launch-checklist`, a toy manufacturer's developer learns that a product manager already built a private one with that exact name. He starts brainstorming alternatives.

The naming rule in Claude Enterprise is narrower than he fears. Plugins live in containers called marketplaces, and a plugin's name is unique within its marketplace. The organization owns its marketplaces, and each member can also have personal marketplaces. The product manager's plugin sits in a personal one, which is a different container from the one he is publishing to.

The Plugins API shows which kind holds a plugin through `owner.type`. The value `organization` means an organization-owned marketplace:

```json
"owner": { "type": "organization" }
```

The value `user` means one member's personal marketplace. The plugin's `marketplace_id` identifies the specific container when two names match.